Sticky sessions bind a client to a specific server. SEP-2575, the Model Context Protocol (MCP) proposal created on 2025-06-18, cites them as an example of the complex and fragile solutions that operators are forced into when MCP is stateful and a simple stateless load balancer cannot be used. The proposal lists three costs: infrastructure gets more complicated, load distribution can become uneven, and horizontally scaling the service is non-trivial.